**Nothing about a claude.ai Project appears when Claude Code starts**

Two causes explain an interactive Claude Code session that says nothing about its usage-report Project. The session may be unable to send one, so verify the version (`attributionProject` needs v2.1.305 or later) and the sending requirements: claude.ai sign-in, direct Anthropic API use, not a cloud session, and `CLAUDE_CODE_ATTRIBUTION_HEADER` not `0`. Alternatively, no source names a Project, so look for a non-empty value in one of them. Runs through `claude -p` or the SDK never display this startup line.